**How Anthropic knows which customer pays**

Who sends a request and who pays for it are identified separately when a product bills customers through Linked billing (beta, Claude API). The payer follows from an ID carried on the request: the ID of the user profile, which is the developer's record for that customer. The sender is the developer's back end, authenticated as the developer's own operator service account. This arrangement applies after the customer has approved the developer's OAuth app.